Mockups for a journaling app show a welcome screen where people can enter with the Claude account they already have. The app's only Anthropic organization was set up through AWS, and the developer can't work out where to register the app.

The feature is signing in with Claude, which is in beta. Claude Platform on AWS, the Anthropic-operated Claude API that is billed through AWS Marketplace, doesn't currently offer it. To support it, the developer creates the app in an organization on the first-party Claude API, the service that is accessed directly from Anthropic.

Two other betas are also missing from Claude Platform on AWS at present: linked billing and workload authorization grants. Many beta features do work there through the standard `anthropic-beta` header, but these three are exceptions, so a design for the journaling app on that platform shouldn't depend on them.